A sales-analytics agent draws charts and writes summary files as it works. Its developer grades the eval runs with a folder window open beside the report, matching file names to conversation steps by hand.

In the hillclimb state schema (v2), which feeds the hillclimb eval report, those files belong on the transcript itself. Each transcript entry is a `Turn`, and its optional `attachments` field holds artifacts produced or consumed at that turn. The report renders them below the turn's content, so a generated plot or a file the model wrote appears at the step where it arose.

Each `Attachment` needs a `ref`, which can be a path relative to the flow root, a `data:` URI or a URL. Its `kind` is inferred from `ref` when omitted.

```json
{
  "role": "assistant",
  "content": "Revenue by region is plotted below.",
  "attachments": [
    {"kind": "image", "ref": "plots/revenue.png", "alt": "Revenue by region"}
  ]
}
```